**What a Claude Tag gateway writes to its logs**

To trace which agent called and whether it was let in, a service that verifies Claude Tag requests needs two things per log entry: the caller's identity and the outcome. The caller's identity is the `sub` claim, which contains the organization ID and agent ID, and the outcome is the service's own decision. The JWT that carried the claim stays out of the logs in every case. That JWT, which a gateway receives in the `Authorization: Bearer` header under Federated agent access, is the identity token.